**I'm a product manager, not a developer. Someone told me Grok Build has a shared workspace that includes people like me. True?**

Yes. The feature is called Projects, and the Claude Marketplace listing for Grok Build, an AI coding platform, describes it as "a multi-agent, multi-teammate workspace". In other words, several AI agents and several people work in the same place. The listing names three roles that Projects serves: engineers, PMs and designers. Projects gives all of them one shared space and one shared context, so that they can build side by side with agents. It corresponds to the planning stage of Grok Build, which the listing sums up as "Plan in shared projects".